`wordpress-lead-generation-audit` is the auditing skill in WordPress Lead Generation & CRO - Automations.app, a Claude marketplace plugin. It takes an exact public URL for a WordPress service, SaaS or publisher site and diagnoses why that URL is not getting quote requests, demo bookings or subscribers. Conversion friction is then ranked using evidence from the page.